# Test plan for a script that changes an agent's `multiagent` type

The script under test moves Claude Managed Agents (beta) agents from the older `coordinator` type to `multiagent_20261001`. Each case states the platform behavior that motivates it.

**Case 1: a single, complete update.** Assert that the script calls `agents.update()` once per agent and sends the entire new `multiagent` block. Changing the type replaces the whole block, so nothing from the old one carries over, and any member that the script omits takes its default.

**Case 2: `workflows` is always present.** Dynamic workflows let an agent start background runs of many agents. They are on by default on `multiagent_20261001`, so a block with no `workflows` member produces a migrated agent with workflows on. For an agent flagged "no workflows", assert the literal value `{"type": "disabled"}`; no other form turns them off.

**Case 3: delegation stays closed.** A `coordinator` agent could delegate only to the agents it listed. On the new type, inline agents (agents that the coordinator defines itself) are on by default. Assert that `subagents.inline_agents` equals `{"type": "disabled"}`.

**Case 4: runs stay closed too.** When workflows are on, assert that `workflows.inline_agents` also equals `{"type": "disabled"}` and that `workflows.predefined_agents` names the same agents as the old list. With inline agents disabled there, that list needs at least one agent.

**Case 5: old sessions are the wrong place to verify.** A session created before the update keeps the old `multiagent` block. The end-to-end check must therefore create a fresh session after the update. A pre-existing session that still behaves like a `coordinator` is expected behavior and should not be counted as a failure.